A backend developer, Tomás, keeps pasting the same reminder into Slack whenever he asks Claude to touch his team's code: watch out for unsafe shortcuts while you're editing. He would like that caution to show up during the edit without having to type it each time.

In Claude Tag, the **Security Guidance** plugin does this. It is Anthropic's plugin (a packaged set of reusable instructions) for having Claude review the code it writes. When the plugin is on in a channel, Claude is warned about risky patterns as it edits files. That warning during editing comes in addition to the plugin's review of code changes when Claude commits, pushes, or finishes a reply.

Since the plugin is off by default, Tomás asks an admin to add it, then starts a fresh thread, because plugin changes reach new threads only. The warnings don't block a commit or a push.